**Three scopes for Zoom whiteboards over MCP**

One write scope and two read scopes make up the set currently advertised for whiteboard access over the Model Context Protocol (MCP) at Zoom. The write scope is `whiteboard:write:whiteboard`, and the read scopes are `whiteboard:read:list_whiteboards` and `whiteboard:read:whiteboard`. As recorded in the Zoom plugin for Claude, all three appear in the OAuth protected-resource metadata of the hosted Zoom Whiteboard MCP server.